"Required" is one of four installation preferences that Claude Team and Enterprise organizations can give a plugin in an organization plugin marketplace. It pre-installs the plugin for members, so it appears in each person's plugin list without any action, labeled "This plugin is required by your organization." Members can't turn a Required plugin off or remove it. The plugin also stays on in Claude Code sessions that sync the member's account plugins.